Registered redirect URIs, the ones already saved on a Sign in with Claude OAuth app (beta), carry no proof requirement while the app is under review. They can remain on domains that you never proved. What does need proof during the review is tied to redirect URI changes: the homepage must be on a proven domain for any such change, and so must each URI you add, unless it's local (`localhost`, `127.0.0.1`, or `[::1]`).